Mark Gilbert, CEO and Co-founder of Zocks, is quoted on Anthropic's Claude for Financial Advisors page. He said the expanded collaboration between Claude and Zocks "brings together data and personal client context that used to be fragmented across sources and systems." In his account, every task and analysis through Claude is now grounded in a more complete understanding of the client, and enterprise firms gain greater flexibility to build AI workflows around how their advisors actually work.